A sales forecasting service worked on Claude Opus 4.6. The developer changed only the model ID, to `claude-opus-4-7`, and every request began failing with a 400 error. The requests still included this field:

```json
{"thinking": {"type": "enabled", "budget_tokens": 10000}}
```

This is manual extended thinking, the legacy mechanism in which `budget_tokens` gives a target for thinking tokens. Claude Opus 4.6 accepts it. On Claude 4.7 and later models, including Claude Opus 4.7, the Claude API doesn't support it and returns a 400 error.

Adaptive thinking is the replacement. In that mode, Claude determines when and how much to think, and the `effort` parameter steers the depth in place of a token budget. The developer removes `budget_tokens` and sends these Messages API fields:

```json
{
  "model": "claude-opus-4-7",
  "thinking": {"type": "adaptive"},
  "output_config": {"effort": "high"}
}
```